Trying to create an API key by hand in the Claude Code workspace from the Claude Console won't succeed, because keys there are minted by Claude Code itself, one for each user, at sign-in. They also end differently from a workspace key. Once the owner is removed from the Claude Code workspace or from the organization, the credential no longer works. That per-user credential is called a Claude Code key.